**Why would I pre-shrink screenshots that the model accepts on turn one?**

*A reviewer told me to resize my computer use captures from the start, even though the first requests go through fine.*

Your reviewer is thinking about image number 21. When a Claude API request contains more than 20 images, a stricter limit on width and height applies to each image in it, and a computer use loop that keeps its screenshots gets there eventually.

Screenshots of 1920x1080 or smaller fit the stricter limit, so they need no extra work. If yours are larger and exceed it, resize them before you send them for the first time. If you prune older screenshots and keep oversized ones, the alternative is to prune often enough to stay at 20 or fewer images per request.